Updating a value in a configuration file takes two abilities: reading the file and writing the change. On the Claude API, Claude gets both, plus file creation, from a tool that Anthropic defines and the developer's implementation executes on the client side, called the text editor tool. A developer does not have to start that implementation from nothing, because a reference implementation from Anthropic exists for it. The same is true of the bash tool.